Elena prefers everything in the terminal. Now and then Claude Code decides a comparison would look better as a web page on claude.ai, and she has been typing "just print it here" into her prompts.

Those pages are Claude Code artifacts, which Claude may publish on its own when output suits a page. Elena can turn them off for her own sessions regardless of her organization's setting, using any one of four methods:

- In `/config`, turn the **Artifacts** row off, which writes `"enableArtifact": false` to her user settings.
- Set `"enableArtifact": false` in a settings file. The deprecated `"disableArtifact": true` also works.
- Set the environment variable `CLAUDE_CODE_DISABLE_ARTIFACT=1`.
- Add `Artifact` to `permissions.deny`.

The settings-file version looks like this:

```json
{
  "enableArtifact": false
}
```